**Troubleshooting: a teammate cannot access Claude Models on Google Cloud (Anthropic managed)**

*Situation.* A developer already calls Claude through Claude Models on Google Cloud (Google managed), the offering that Google runs within Agent Platform. The team now tries Claude Models on Google Cloud (Anthropic managed), where Anthropic operates the Claude API, and the developer lacks access despite using the same Google Cloud credentials.

*Check the IAM roles.* IAM roles are the Google Cloud roles that grant access. The two offerings share a credential type, but access to each one is granted separately. Agent Platform IAM roles cover the Google managed offering. For the Anthropic managed offering, the roles are these:

- `roles/claude.admin`
- `roles/claude.user`
- `roles/claude.viewer`

To decide which role to grant, consult the reference titled "IAM permissions for Claude Models on Google Cloud (Anthropic managed)". It is dedicated to this offering and lets you look up three things: permissions, roles, and audit log types.

*Check that account setup was done.* On the Anthropic managed offering, setting up the account precedes the first request. A team that arrived from the Google managed side followed a different sequence, so confirm that someone completed this step. Look in the Google Cloud console for the option labeled **Anthropic managed**.

*Check the destination.* Traffic for the Anthropic managed offering goes to `claude.googleapis.com`, with a URL that ends in a Claude API path such as `.../invoke/v1/messages`. A URL ending in `:rawPredict` or `:streamRawPredict` means that the code is still calling the Google managed offering.